To understand how well Claude could auto-generate circuit board reference designs, and to make it better at the task, Anthropic partnered with the custom circuit board maker Diode Computers on a joint initiative. Reference designs lay out the supporting components that a chip needs in order to operate. Anthropic's account of the work appeared on December 12, 2025, under the title "Making Claude a better electrical engineer."